The lead of a warehouse inventory chatbot project is writing setup steps for new hires. Each person needs a separate saved login for the project's Claude Platform workspace, and two people have already clicked the wrong workspace in the browser.

Anthropic's `ant` CLI handles this with named profiles, which are saved logins. `ant auth login --profile <name>` creates the profile if it doesn't exist and shows an organization and workspace picker in the browser. Adding `--workspace-id` binds the profile directly to that workspace and skips the picker:

```sh
# choose in the browser
ant auth login --profile inventory

# bind directly, no picker
ant auth login --profile inventory --workspace-id wrkspc_01...
```

The second form, with the project's full workspace ID filled in, suits the setup steps because nobody has to choose. The choice matters since the Claude API shows a token only the resources of its own workspace.